A salesperson at a commercial flooring company finishes a phone call with a hotel buyer and later holds a meeting with the same person. She wants both recorded against the right contact and the right deal.

The CRM field mapping in Anthropic's Small Business plugin (`crm-of-record.md`) gives the form that activity logging takes in each system. In HubSpot it is a note on the contact timeline. In Zoho CRM it is a record in `Calls` / `Tasks`, or a Note.

Salesforce has the most structure. A call or an email is logged as a `Task`, and a meeting as an `Event`. Either one sets `WhoId` to the contact and `WhatId` to the opportunity, Salesforce's deal record. If her company uses Salesforce, the phone call becomes a `Task` and the meeting an `Event`, both with the buyer as `WhoId` and the hotel deal as `WhatId`.